Charlie Flanagan, Chief AI Officer of Balyasny Asset Management, described 2026 this way in a September 2026 interview with Anthropic: "2026 is the year we moved from AI systems that do search to AI systems that do work." He attributed the change not just to the models but to the harnesses around them, such as Claude Code. In his account, these let the firm hand an AI an outcome rather than a prompt and have it continue until the job is complete.